**What can the Claude Admin API actually manage? I assumed it was only for API keys.**

API keys are just one of the resources. The Admin API, the Claude Platform interface for administering an organization in code, covers these:

- Members of the organization and the roles they hold
- Invites to the organization
- Workspaces, along with each workspace's members
- API keys
- Service accounts, federation issuers, and federation rules

The last group carries a condition. Service accounts, federation issuers, and federation rules can be managed only with an access token that has the `org:admin` scope. If your automation touches any of those three, plan to authenticate with that token, since a Console Admin API key won't be accepted there.